**`type`, `error` and `request_id`: the error body's three keys**

`type`, `error` and `request_id` are the top-level keys of the JSON body that accompanies an HTTP error status from Claude Managed Agents (beta) endpoints. The layout is the standard Anthropic API error format.

```json
{
  "type": "error",
  "error": {
    "type": "invalid_request_error",
    "message": "Description of what went wrong"
  },
  "request_id": "req_011CRv1W3XQ8XpFikNYG7RnE"
}
```

The outer `type` reads `"error"`. The nested `error` object names the specific kind of failure in its own `type` and describes it in `message`.